`pip install anthropic` installs the Anthropic Python SDK, and that base package already contains every cloud platform client class: `AnthropicVertex`, `AnthropicGoogleCloud`, `AnthropicBedrockMantle`, `AnthropicBedrock`, `AnthropicAWS` and `AnthropicFoundry`. All six are imported from `anthropic`. Five of them also need extra dependencies, which come from pip extras: `vertex` for `AnthropicVertex`, `google_cloud` for `AnthropicGoogleCloud`, `bedrock` for the two Amazon Bedrock classes, and `aws` for `AnthropicAWS`. `AnthropicFoundry` needs no extra. `AnthropicAWS` and `AnthropicGoogleCloud` are in beta.

```python
from anthropic import (
    AnthropicAWS,
    AnthropicBedrock,
    AnthropicBedrockMantle,
    AnthropicFoundry,
    AnthropicGoogleCloud,
    AnthropicVertex,
)
```